**I'd like something to look over what my agents did after the fact. Is there a switch in Claude Managed Agents for transcript review, or do I build it?**

The safeguard recommended here is a job that you run yourself. Claude Managed Agents (beta) security guidance describes an offline reviewer: a job of your own that reads each session's events.

Run it on a schedule, and have it review every session that went idle or terminated. Covering each of those sessions means the reviewer reads every transcript, not a sample. This measure is optional, and it comes lower in priority than settings such as `limited` networking, vault-held credentials, and per-tool permission policies.